A developer helping a news desk try out video work in Claude wants to know which named operations exist for asking questions, cutting clips, captioning, making preview images and saving files. The VideoDB connector's marketplace listing names its tools, and these are the ones for those jobs:

```
ask_video
ask_collection
generate_clip
compile_clips
create_highlight_clip
add_subtitles
generate_thumbnail
download_stream
download_timeline_render
```

Questions go through ask_video and ask_collection. Clips come from generate_clip, compile_clips and create_highlight_clip. Subtitles use add_subtitles, thumbnails use generate_thumbnail, and downloads use download_stream and download_timeline_render. With this list the developer can match each newsroom request to a listed tool name.